The `data-consolidate` skill in Claude for Manufacturing can run on live connectors alone when no files are available, and it treats that as a complete outcome. It tells Claude to ask for the date window, or take it from the plant context, then pull the ERP and any live CMMS (maintenance system) connector scoped to that window. The tabs emitted are parts, production work orders, sales orders, inventory, assets, purchase orders and maintenance work orders. Claude is also to state that every source was connector-sourced, so the freshness banner shows connector timestamps and not an export cadence.